**Our Claude agent loads three things: our own policy file, the user's project instructions, and notes saved from earlier sessions. Can they all go in a system message?**

Only the first, and only if you alone control that file. On the Claude API, placement follows who controls the content and how far the user expects Claude to trust it:

- A file that the developer alone controls may go in a system message.
- A file the user expects Claude to follow, such as their project instructions, can go in a user message.
- A file or stored memory the user wouldn't expect Claude to trust goes only in a `tool_result` block.

If your saved notes fall under the third case, the rule covers their first version too. Deliver it in a `tool_result` from the beginning, not only for later updates.